**Q: I can open the Billing page in Claude for government just fine, but there's no dollar amount, only a message. Is it broken?**

Probably not. The Billing page shows the billing account's available balance only in certain cases, and otherwise it explains why no balance appears, which is likely the message you're reading. Your organization must use self-managed seat tiers, the tiers whose usage draws directly from the account's balance. On top of that, your organization must either manage the billing account or be the only organization on it. So an organization with no self-managed tiers sees no balance, and neither does one that shares the account with other organizations without managing it.